**`handoffs` versus the `Agent` tool**

In the OpenAI Agents SDK, `handoffs=[specialist]` exposes a tool called `transfer_to_specialist`. When it is called, the specialist takes over the conversation and the first agent is done. The Claude Agent SDK works differently. Its top-level agent, the orchestrator, delegates a task to a subagent (a specialist agent it can call on) through the `Agent` tool. The subagent's results come back to the orchestrator, which stays in control of the conversation. Developers porting a Python app between the two SDKs need to adjust their mental model at this point.